A trivia-night app needs novel titles from Claude Opus 5.6 as a typed Java object, and its developer has hit a compatibility issue with the SDK's pre-send schema check. What does the complete request look like with that check turned off?

Use structured outputs in the Claude Java SDK, where a class defines the JSON schema for Claude's response:

```java
import com.anthropic.core.JsonSchemaLocalValidation;
// ...

static class BookList {
    public List<String> books;
}

void main() {
    StructuredMessageCreateParams<BookList> createParams = MessageCreateParams.builder()
        .model(Model.CLAUDE_OPUS_5_6)
        .maxTokens(2048)
        .outputConfig(BookList.class, JsonSchemaLocalValidation.NO)
        .addUserMessage("List some famous late twentieth century novels.")
        .build();
}
```

The chain starts from `MessageCreateParams.builder()` and ends in `StructuredMessageCreateParams<BookList>`. The second argument to `outputConfig` disables local validation, while the API still validates the schema remotely. `BookList` is `static` because Jackson, the library that deserializes the response, can't instantiate non-static inner classes.